**related-skills-surfacer (legal-builder-hub)**

The related-skills-surfacer skill, run as `/related-skills-surfacer`, belongs to the legal-builder-hub plugin in Anthropic's claude-for-legal GitHub repository. The plugin handles discovery and installation of community legal skills. This particular skill looks at recent activity in the user's other plugins and suggests community skills related to that work. Its stated reasoning is that "The community might have built the thing you're about to build." When it finds something relevant, it is meant to mention it once, briefly and non-intrusively.